Opening a greenhouse vent requires code that lives only inside a farm's control software. The developer wants a climate-monitoring agent to request that action while the farm's application stays the one performing it.

A custom tool in Claude Managed Agents works this way: the developer's application handles the call and returns the result, rather than Anthropic running it. The exchange has a fixed order.

1. The agent emits an `agent.custom_tool_use` event.
2. The application reads that event's `evaluated_permission`.
3. Only if the call is allowed, the application runs the tool, here the vent routine.
4. The application sends back a `user.custom_tool_result` event carrying the outcome.

The second step is the one to guard. A handler that opens the vent on every `agent.custom_tool_use` event, without checking `evaluated_permission`, would also act on calls that were not allowed.